**What the Zoho Books connector can supply to a month-end close**

The month-end-prep skill in Anthropic's Small Business plugin (GitHub repository anthropics/knowledge-work-plugins) has a reconciliation reference for Zoho Books alongside sibling references for QuickBooks and Xero. All three share the close sequence and the close packet. The Zoho Books version differs in what Claude reads and in which signal marks something as needing attention, because the connector exposes different data.

According to that reference, the connector holds sales documents: invoices, estimates, sales orders and customer payments. It also holds expenses and purchase orders, and contacts for both customers and vendors, with a 1099 flag. Bank and cash accounts come with balances and an uncategorised count. The chart of accounts comes with balances when `list_chart_of_accounts` is called with `showbalance`. The organisation record gives country, currency and fiscal year start.

Bills and vendor payments are missing, as are journals, bank transactions or a bank feed, and every report, including P&L, cash flow and aging. The skill tells Claude to state these gaps in the packet, since an accountant needs to know which parts came from the connector and which came from an export.

The "needs attention" signal for this ledger is a count. Calling `list_bank_accounts` with `filter_by=Status.Active` returns each bank and cash account with `current_balance`, `bank_balance` and `uncategorized_transactions`. The last field counts bank-feed lines that the owner has not yet coded. Step 2 of the close reports it per account, and the "Needs attention" row of the Step 6 summary block carries it forward.